Priya is the only tester on a four-person team that ships a booking website. She already uses Claude while she works and wants it connected to the product that holds her team's end-to-end tests, the checks that exercise the application as a whole.

The mabl plugin in the Claude marketplace on claude.com fits her case. It is the MCP server for mabl, the connector through which mabl's functions are offered as named tools. The listing sums up its purpose in one line: "Author, run, edit, and analyze end-to-end tests". Those four verbs cover Priya's work, from writing a test to studying its outcome.

To get it, she opens https://claude.com/marketplace/plugins/mabl and selects "Add to Claude", which opens in a new tab.